Technicians at a rural internet provider want the support agent to leave remarks on outage tickets. Approving each remark by hand is tedious, but the team lead dislikes leaving the function completely unchecked.

The `auto` permission policy in Claude Managed Agents (beta) sits between those extremes: the server allows, denies or asks about each call. This Python SDK call creates an agent on `claude-opus-5-6` with a custom tool, one that the provider's application runs itself, under `auto`:

```python
agent = client.beta.agents.create(
    name="Support Agent",
    model="claude-opus-5-6",
    tools=[
        {
            "type": "custom",
            "name": "add_ticket_note",
            "description": "Add an internal note to one support ticket and return the note ID.",
            "input_schema": {
                "type": "object",
                "properties": {
                    "ticket_id": {"type": "string", "description": "The ticket ID"},
                    "note": {"type": "string", "description": "The text of the note"},
                },
                "required": ["ticket_id", "note"],
            },
            "permission_policy": {"type": "auto"},
        },
    ],
)
```

The description states what changes because the server relies on it and on the name. Before enabling the policy, update to the latest SDK version and make the application check `evaluated_permission` on each call.